An integration that manages who administers an account-level Zoom Team Chat channel works only with admin scopes. The Zoom plugin in the `anthropics/knowledge-work-plugins` repository maps each task to one granular OAuth scope in its `granular-scopes.md` file. Seeing the current administrators requires `team_chat:read:list_administrators:admin`. Removing administrator status from several people at once requires `team_chat:delete:batch_administrators:admin`. Raising ordinary channel members to administrator requires `team_chat:write:administrator:admin`. None of these endpoints lists a scope without the suffix.